The Semrush plugin for Claude gives access to four bodies of data, according to its listing in the Claude marketplace. The listing counts 28.6 billion keywords, 808 million domain profiles, 142 geo databases and 43 trillion backlinks, a backlink being a link that points to a site from another site. It calls this "the data behind every SEO, competitor, and market decision worth making."